nCino Mortgage Admin MCP, the plugin for managing nCino Mortgage users and org structure from Claude, makes two commitments about every action it performs. According to its Claude marketplace listing, each action runs against the user's existing permissions, and each action is written to the audit trail. The listing's own wording is: "Every action runs against your existing permissions and is written to the audit trail."